The `"error"` value of `prefix_mismatch_behavior` makes a Claude Message Batches item strict about its thinking blocks. If any block fails the prefix check, because something before it changed after Claude produced it or a thinking block between others was moved or omitted, the item resolves as `errored`. The value goes inside the item's parameters:

```json
"params": {
  "thinking": {
    "type": "adaptive",
    "block_binding": {"prefix_mismatch_behavior": "error"}
  }
}
```

The setting is a beta control tied to the header `anthropic-beta: thinking-binding-controls-2026-08-01`. Without any value, the API drops the invalid blocks or, on some models, can let them through.